The `tabular-review` skill, part of the `corporate-legal` plugin in Anthropic's `claude-for-legal` repository, delivers its review table either as an `.xlsx` file or in Google Sheets, and it asks the user which one to produce. Whichever is chosen, three more outputs are always written: a `.csv`, a `_sources.csv` and a markdown version. The output carries a work-product header.